**We required a tag on all chats and sessions, so I told finance that 100% of Claude usage would be coded. Yet "No tag" still has spend in it. How?**

On Claude Enterprise, requiring a tag on chats and sessions produces a prompt, not a block, so full coverage isn't guaranteed. Work can still go untagged in Claude Mobile, Claude for Office, Claude in Chrome, voice mode, incognito chats, the Claude API, Remote Control, background sessions, Cowork scheduled tasks, and earlier versions of Claude Code (the terminal and VS Code prompt needs 2.1.345 or later). Claude also doesn't ask for a value in existing chats or in projects. When the Spend by tag report is grouped by a tag, spend with no value appears as "No tag".